**Enums, ranges, optional fields and nested objects in Python tools**

Some arguments of a custom tool call for more than a name and a type: a fixed set of allowed values (an enum), a numeric range, a field that may be left out, or an object nested inside another. In the Python Claude Agent SDK, these cases go beyond the simple `{"latitude": float}` style of dict. The answer is to hand the `@tool` decorator a complete JSON Schema dict as the input schema, which it accepts directly.